**Glossary of API features added to Anthropic's `ant` CLI from version 2.18.0**

**Async tools.** Added in 2.18.0 (2026-12-09). The feature came with a `status` field on tool results, the `wait_20261101` tool, and `capabilities.async_tools`.

**`async_tools` and `permission_policy`.** Both are Managed Agents additions from 2.18.0. Sessions and deployments received `async_tools`, and custom tools received `permission_policy`.

**Claude Tag Bundles.** Support grew over three releases. The repositories and plugins endpoints came first, in 2.18.0. Read-only repositories followed in 2.20.0 (2026-12-14). Creating and renaming Bundles, along with Bundle credentials and domains, did not arrive until 2.24.0 (2026-12-22).

**Connectors, Connector Requests and Connector Request Blocks.** These three Admin API resources were added together in 2.18.0.

**IP allowlist.** Version 2.18.0 added two operations on it, reading the list and replacing it.

**Saved account ID.** An authentication change in 2.18.0 stored the account ID with the login.

**Project tags.** Version 2.19.0 (2026-12-10) added them to the Admin API and let the usage and cost reports filter and group by them.

**claude.ai Project filtering and grouping.** This also reached the usage and cost reports in 2.19.0, alongside the Project tag options.

**Chat and session tags.** The usage and cost reports gained these one release later, in 2.20.0. A report that relies on Project tags therefore needs 2.19.0 or later, while one that relies on chat or session tags needs 2.20.0 or later.